Claude Opus 5.5 breaks compatibility with Claude Opus 5 on the Claude API in four places. Thinking cannot be disabled, which leaves effort (default `medium`) as the only control. Forced tool use through `tool_choice` returns a 400 error. Thinking blocks are tied to the model and to the conversation that produced them. Finally, computer use on Claude Opus 5.5 requires the `computer_toolset_20260801` toolset.